**How can I tell when a customer's restriction will lift, and should I pause their access until then?**

Look at `expires_at` on the entry in the Claude Platform user profile's `enforcement_actions` list. A timestamp there is the moment the action ends by itself. A `null` means that the action has no end date. When a restriction does have an end date, you aren't required to stop serving that end customer while you wait. A restriction of that kind might cover only some models, and some of the customer's requests might still succeed. Anthropic can refuse requests that carry the profile's ID while the restriction is open, so keep handling refusals for that customer.